**Long reports that stop mid-sentence**

Priya builds a service that asks Claude for long market reports. Some replies end halfway through a paragraph, so she wrote a loop that requests the rest and glues the pieces together.

The Anthropic TypeScript SDK has a beta helper for this, `betaAutoResumeMiddleware`. It finishes turns that stop early. When a response stops at `max_tokens`, the server timeout or `pause_turn`, the middleware resumes the turn, and a single call returns all the output as one response.

```ts
import Anthropic, { betaAutoResumeMiddleware } from '@anthropic-ai/sdk';

const client = new Anthropic({ middleware: [betaAutoResumeMiddleware({ maxResumes: 3 })] });
```

Three kinds of request are excluded: requests that set `thread`, `countTokens()` calls and batches. The middleware does not apply to them, and they do not get the `resumption-2026-10-08` beta. If Priya's nightly batch job needs that beta, she has to pass it in `betas` herself.